**Section 8 in the clinical-trial-protocol skill: layout and efficacy assessments**

Anthropic's life-sciences repository on GitHub includes the clinical-trial-protocol skill, which generates clinical trial protocols for medical devices or drugs. Its Step 4 subskill, `references/04-protocol-operations.md`, produces protocol Section 8, "Study Assessments and Procedures," at a target length of 800 lines. Within that total, 8.1 Efficacy Assessments has a target of 100 lines, 8.2 Safety and Other Assessments 200 lines, and 8.3 Adverse Events and Serious Adverse Events 300 lines. One instruction for 8.3 is flagged as critical: Claude is to generate all subsections from 8.3.1 through 8.3.9, with complete regulatory definitions.

Section 8.1 opens with the primary endpoint. Claude is told to describe how it is measured and to identify the instrument or scale by name, range and clinically meaningful difference, citing a validation reference when the scale is a validated one. The text ties timing to the protocol's Schedule of Activities and states who performs the assessment: a trained investigator, a blinded assessor, a central reader, or the participant through self-report. It also covers standardization procedures and data collection, meaning source documents and entry in the electronic Case Report Form (eCRF). Each of the 2-5 secondary endpoints then receives similar detail.

To support these descriptions, the skill lists example validated instruments, which are to be chosen as appropriate for the indication. For quality of life it names EQ-5D-5L, EORTC QLQ-C30 and SF-36. Karnofsky, ECOG and the Barthel Index are its functional assessments, and MMSE and MoCA are its cognitive assessments. As imaging criteria it gives RECIST v1.1 for solid tumors and Lugano for lymphoma.